Which organization gets credit for a Claude Academy course is settled the moment the course first enters the learner's Academy history. That can be an enrollment on Academy or an import of history from the old anthropic.skilljar.com site, and the earlier event decides. The organization the learner was signed in with then is the one the course counts toward, unless the learner moves it afterward. This rule determines which courses appear for each current member in an organization's Org reports.